To learn how a long background job is going, a wildlife survey app keeps sending its agent "are you done yet?" messages. Its developer would also like to see what a single helper did with one batch of field notes.

Claude Managed Agents (beta, header `managed-agents-2026-04-01`) exposes both levels for a workflow run, which is the server executing a program the agent wrote to run many agents. For the run as a whole, read the session's event stream, because run events are delivered there. For an individual helper, use session threads: each agent in the run works in one, and each thread has an event stream of its own. Threads can be listed, read and streamed, so the app can find the helper's thread and inspect its events.

Workflow runs depend on the `multiagent_20261001` type, which is not offered on Amazon Bedrock.